# Side by side: Google KMS and Azure Key Vault for MCP Registry HTTP authentication

HTTP authentication to the official MCP Registry (in preview) uses a proof file at `/.well-known/mcp-registry-auth` on your domain. The `mcp-publisher` CLI can sign with a key from either cloud service. Shell variables below stand for your own domain, project, subscription and resource names.

**Google KMS** uses an Ed25519 key in a global keyring. Its setup ends by enabling Application Default Credentials, so that the publisher tool is able to sign.

```bash
gcloud auth login
gcloud config set project "${MY_PROJECT}"
gcloud kms keyrings create "${MY_KEYRING}" --location global
gcloud kms keys create "${MY_KEY_NAME}" --default-algorithm=ec-sign-ed25519 --purpose=asymmetric-signing --keyring="${MY_KEYRING}" --location=global
gcloud auth application-default login

mcp-publisher login http google-kms --domain="${MY_DOMAIN}" --resource="projects/${MY_PROJECT}/locations/global/keyRings/${MY_KEYRING}/cryptoKeys/${MY_KEY_NAME}/cryptoKeyVersions/1"
```

**Azure Key Vault** uses an ECDSA P-384 key in a vault that belongs to a resource group. The `az` commands match those used to prepare for DNS authentication.

```bash
az login
az account set --subscription "${MY_SUBSCRIPTION}"
az group create --location westus --resource-group "${MY_RESOURCE_GROUP}"
az keyvault create --name "${MY_KEY_VAULT}" --location westus --resource-group "${MY_RESOURCE_GROUP}"
az keyvault key create --name "${MY_KEY_NAME}" --vault-name "${MY_KEY_VAULT}" --curve P-384

mcp-publisher login http azure-key-vault --domain="${MY_DOMAIN}" --vault "${MY_KEY_VAULT}" --key "${MY_KEY_NAME}"
```

| | Google KMS | Azure Key Vault |
| - | - | - |
| Subcommand | `google-kms` | `azure-key-vault` |
| Key identified by | `--resource` | `--vault` and `--key` |
| Proof record | `v=MCPv1; k=ed25519; p=${PUBLIC_KEY}` | `v=MCPv1; k=ecdsap384; p=${PUBLIC_KEY}` |

From that point the two flows are alike. The initial `mcp-publisher` attempt exists to show the public key, labelled "Expected proof record". Copy it into `./mcp-registry-auth`, host the file on the domain, and issue the identical login command a second time.